The suffixes `:read`, `:write`, `:read:admin`, `:write:admin` and `:master` set the reach of Zoom's classic OAuth scopes for Phone SMS, Phone voicemail and Recording, as described in `classic-scopes.md` in the Zoom plugin of Anthropic's knowledge-work-plugins repository. A `:read` scope views your own data, and a `:write` scope views and manages your own data. The `:read:admin` and `:write:admin` forms do the same for all users. A `:master` scope views and manages subaccounts' data. For example, `recording:read` is "View your recordings", while `recording:read:admin` is "View all user recordings".